The action-creator skill, part of Anthropic's email-agent demo in the anthropics/claude-agent-sdk-demos repository, describes five steps by which a user triggers an action, which is a one-click email operation defined by a template. First, the agent discovers the template by reading the available actions during conversation. Second, it creates an action instance by providing specific parameters for the user's situation. Third, the user sees that instance as a clickable button in the chat. Fourth, the user clicks, and the action executes with its pre-filled parameters. Fifth, a success or failure message appears in the chat. The demo is intended for local development only.